Developers who authenticate to Claude with Apple's App Attest write no attestation logic, because the beta Swift package Claude for Foundation Models obtains access tokens and renews them upon expiry by itself. On a device's first use of Claude, a challenge is fetched from Anthropic, and a verified attestation is later exchanged for the token. The step in between, attesting the device, uses Apple's `DCAppAttestService`. An app opts into this flow by choosing the `.appAttest` authentication mode.